# How to Prepare Before Testing an Unfamiliar Server in MCP Inspector v2

Use these steps when you are about to connect the MCP Inspector to a Model Context Protocol server that you did not write.

1. **Know what the Inspector already handles.** It treats the server under test as untrusted input. Whatever the server sends is escaped, sandboxed or bounded, and OAuth requests that the server can steer are kept from reaching cloud metadata services.

2. **Consider what the process can read.** A stdio server, one that the Inspector starts as a process, runs as you. Files readable by the Inspector are usually readable by that server.

3. **Find out where your secrets are.** The Inspector uses the OS keychain if one exists. If the keychain cannot be reached, it falls back automatically to `~/.mcp-inspector/secrets.json`, which is plaintext unless you supply a key.

4. **If you use the Docker image, know what it provides.** Its `node:22-slim` base is digest-pinned, dependency install scripts never run, and `tini` as PID 1 reaps processes left by stdio servers. The Inspector runs as the non-root `node` user, able to write only its home directory, while `root` owns the installed package. A container has no keychain: secrets stay in memory unless you mount a volume on `/home/node/.mcp-inspector`, which puts them in a file that is plaintext without a key.

5. **Publish container ports on loopback.** `-p 127.0.0.1:6274:6274` limits access to your machine. A bare `-p 6274:6274` offers the process-spawning backend and the page that discloses its token on all host interfaces. Use the same `127.0.0.1:` prefix for `6275` and `6278` if you publish the MCP Apps listeners.